**Reading the tagline of Pyvar Portfolio Analytics**

The Claude marketplace summarises the Pyvar Portfolio Analytics plugin, filed under Finance and Finances, in a single compressed line: "50 functions: Markowitz/BL/risk-parity, Sharpe/Sortino, Brinson, FF5, PCA, HMM, ESG". Each cluster in that line names a family of portfolio-analytics methods, and unpacking them shows the range that the 50 functions span.

The first cluster is portfolio optimisation, meaning methods for choosing how much weight each holding receives. Three approaches are named: Markowitz, Black-Litterman (shortened to BL) and risk-parity.

Measurement comes second. The tagline mentions Sharpe and Sortino, two measures of risk-adjusted return, and the plugin's longer description adds drawdown alongside them, writing the group as "Sharpe/Sortino/drawdown".

Attribution and factor models follow. "Brinson" stands for Brinson attribution, and FF5 corresponds to the Fama-French factor models that the longer description spells out.

Three abbreviations close the line without further explanation: PCA, HMM and ESG. In ordinary quantitative-finance usage they stand for principal component analysis, hidden Markov model, and environmental, social and governance.

Taken in order, the tagline of this marketplace plugin moves from building a portfolio (Markowitz, BL, risk-parity), to measuring it (Sharpe, Sortino), to explaining its results (Brinson, FF5), and ends with PCA, HMM and ESG.